`allowed_domains` and `blocked_domains` restrict the `web_search` and `web_fetch` tools in Claude Managed Agents (beta) from the agent side, since they are set on the tool's entry in the agent toolset. They matter for self-hosted environments and for `unrestricted` networking, neither of which limits those tools. Java and PHP spell them `allowedDomains` and `blockedDomains`; C# and Go spell them `AllowedDomains` and `BlockedDomains`.